Professor Daniel MacArthur of the Centre for Population Genomics told Anthropic that the power of tools like Claude lies in weaving different complex types of information together in ways human experts can instantly use and easily validate against the evidence. He said the goal "isn't to replace expert human labor, but to allow clinical curators to make more sense of more data at the right time." His team regards AI tools empowering human expertise as the only way to make genetic diagnosis work at scale.